`/explain`, saved as `.claude/commands/explain.md`, is an example slash command in the command-development skill of Anthropic's plugin-dev plugin for Claude Code. It accepts a file or a function, and the `@$1` in its first line references that first argument:

```markdown
---
description: Explain how code works
argument-hint: [file-or-function]
---

Explain @$1 in detail
```

The prompt then lays out five parts for Claude's answer: an overview, a step-by-step walkthrough, inputs and outputs, edge cases and usage examples. Its last line sets the audience: "Explain at level appropriate for junior engineer."